**Choosing where inference runs in Claude Managed Agents**

Developers who use Claude Managed Agents can decide where inference, the running of the model on their requests, takes place. The choice can be made for an agent, or it can be made for an individual session. According to Anthropic's changelog entry of August 7, 2026, the setting that controls the location at both levels is this one:

```
inference_geo
```